On Friday afternoon an event coordinator asks where the venue booking stands this week. Months of older messages about venues exist, and she needs the current state. For time-sensitive queries, the search skill in Anthropic's enterprise-search plugin tells Claude to prioritize recency when ranking results. Claude looks for time constraints while parsing the query, including recency signals such as "this week", "last month" or specific dates. Freshness is also one of the skill's four ranking factors, next to relevance, authority and completeness, and it states that more recent results rank higher for status and decision queries. Her question carries both a recency signal and a request for status, so the newest messages about the booking move up in the ranking.